Programmatic tool calling suits an agent on the Claude API that issues several tool calls in the course of a task. Claude runs those calls from code, and what enters the context is only the filtered result. According to the feature's documentation, this produced 24% fewer input tokens on agentic search benchmarks, and the score on those benchmarks was higher as well. It belongs to Claude Platform's input-trimming levers, alongside tool search with deferred loading.